**Worked example: finding a Claude Code course through the Claude Academy connector**

A developer wants to study Claude Code without leaving Claude. She adds the Claude Academy connector from the claude.com marketplace, which lets her search, read, and work through courses and tutorials from Claude Academy, Anthropic's learning site. Finding a course on a topic is one of the requests it supports, alongside listing what is available for a product and walking through a tutorial.

**The search.** She asks Claude to find a course about Claude Code. The tool suited to this is `search_academy`, which searches courses, lessons, tutorials, and use cases. Because it has filters for kind and product, the search can be narrowed to courses as the kind and Claude Code as the product.

**What happens to her search words.** The connector's listing says that its server logs never record search text or who she is. It adds a condition: where search ranks by meaning, one of Anthropic's service providers also processes the search words.

**The outline.** Next she asks what one of the courses covers. For a course, `get_content` returns the summary, the objectives, and the lesson list, so Claude can describe the course from those three parts.

**The lessons.** She asks for the text of one lesson, and the same tool returns a single item's text. If she picks a members-only lesson or a quiz, `get_content` won't return its full text.